**Our AWS account now shows as Linked in Anthropic's Verification Portal. That means we're approved for the programs, correct?**

It doesn't. A linked cloud account on Claude Platform proves that you administer the account, and it is not an approval. Your organization must still be approved for each Anthropic program. Some programs, such as the Cyber Verification Program, also have access levels that you turn on account by account.

There's a consequence in the other direction as well. Any program that your organization is already approved for can apply as soon as an account is linked. For that reason, link only the AWS accounts, Google Cloud projects, or Azure subscriptions that should have those programs, and leave the others unlinked.